**How to research a regulation or industry trend with AI**

This procedure follows the policy and legislation tracking exercise in Claude Academy's AI Fluency for Small Businesses course. It applies to regulations, compliance requirements and industry trends.

**Step 1: Pick an area.** Choose something relevant to your business, such as local zoning laws, licensing requirements, tax changes or labor regulations.

**Step 2: Identify four things before you write the prompt.**
- The specific regulation, policy or trend you want to understand.
- Your business context: what you sell or provide, where you operate, who your customers are, and why the topic matters to your operations.
- What you need to know, such as the impact on your business model, compliance steps, deadlines, cost implications or competitive considerations.
- The time frame or geographic scope: local, state or federal, and whether you care about changes in the past year.

**Step 3: Write a detailed prompt** from those notes and share it with the AI.

**Step 4: Mark claims to verify.** Find at least two statements in the response that need checking against official sources, such as government websites, regulatory bodies or industry associations.

**Step 5: Look for gaps and weak spots.** Note any missing perspective, for example whether the answer addressed businesses of your size specifically. Flag anything that seems outdated or overly general, and anything that blends rules from different jurisdictions.

**Step 6 (stretch goal): Trace one claim.** Select a key regulatory claim from the summary, such as a specific fee, deadline or threshold, and ask the AI to track down where it originally comes from. Verify it yourself, then compare how accurately the AI represented that original material.